**One vendor we call takes its key as a query parameter, and another wants it in the POST body. Can an environment variable credential on self-hosted Claude Managed Agents handle those?**

No. The egress gateway, `cma-egress`, is the proxy between your sandboxes and the internet, and it writes a credential's real value into request headers only. Your sandbox holds a placeholder for the secret, and the gateway never fills in the real value in a URL or in a request body. That rules out both of your vendors' schemes.

Even among headers, the default is narrow: `Authorization` is the only one that the gateway swaps until you configure more. If either vendor also accepts its key in an `Authorization` header, have the agent's command send the placeholder there.